Before writing any logic for a fishing-conditions advisor, a C# developer has to pick the `using` lines for a file that will call only `client.Beta.Messages`. Importing both of the SDK's Messages namespaces seems like the careful choice.

It breaks the build instead. In the Anthropic 13.1.0 C# package, several beta types have no `Beta` prefix, among them `MessageCreateParams`, `MessageCountTokensParams`, `Speed`, `Display` and `Effort`. Adding `using Anthropic.Models.Messages;` next to the beta import makes those unprefixed names ambiguous, and the compiler reports error CS0104. The safest setup for Claude's beta Messages endpoint imports the beta namespace alone:

```csharp
using Anthropic.Models.Beta.Messages;
```

With that single Messages import, `MessageCreateParams` refers to the beta class. A file that also needs non-beta types can bring them in under an alias, `using NonBeta = Anthropic.Models.Messages;`.